**Q: For my ALLOW/BLOCK classifier in Python I've been taking whatever comes first in Claude's response content as the label. That's always the text, right?**

Not always. The response may start with a thinking block, so the first item is not guaranteed to hold your label. The Claude Cookbook recipe "Building a moderation filter with Claude" (published March 3, 2024), which calls `claude-haiku-5-5` through the Anthropic Python SDK, selects blocks by type instead of by position:

```python
"".join(block.text for block in response.content if block.type == "text").strip()
```

Here `response` is the object returned by `client.messages.create`, and `response.content` holds its blocks. The expression keeps only blocks whose `type` is `"text"`, joins their text together, and strips surrounding whitespace. What remains should be the label, "ALLOW" or "BLOCK", whether or not a thinking block came first.